**Q: Checking my accounting logic for the Claude beta Messages API: the top-level usage numbers leave out the tokens spent on compaction. Correct?**

Correct. The tokens of a `compaction` entry are not included in the top-level `usage` fields. That entry appears in `usage.iterations`, the per-iteration breakdown in the `BetaUsage` object, and it reports the token usage of the compaction operation: the server-side request that summarizes the context being closed.

Code that reads only top-level fields such as `input_tokens` and `output_tokens` will not see those tokens. To see what compaction used, read the `compaction` entries in `usage.iterations`, which are `BetaCompactionIterationUsage` objects.